**An employee mentioned medication in a work chat with Claude**

Marco, a sales rep, asked Claude to help rearrange his week around therapy appointments and mentioned a new medication. Later he hears that his company, on a Claude Enterprise plan, analyzes samples of team transcripts, and he wonders whether a manager will read a recap.

The feature is smart reports, which describe a team's work with Claude and its cost. Health and medical is a restricted topic there, covering physical or mental health, pregnancy, medical leave, medication, therapy, and substance use. When Claude identifies a session as involving this topic, the report uses it only for aggregate analysis and shows no session summary. Whoever creates the report also can't add custom questions about these subjects. Both protections are always on, so an admin has no way to disable them.